# How Claude Code group configurations are assigned

Server-managed settings are Claude Code configuration that an organization's Owners define on claude.ai and that clients fetch from Anthropic's servers. An Enterprise plan offers an alternative to a single organization-wide configuration: each group of members can have a configuration of its own. Organizations with HIPAA enabled can't use group configurations yet. A group has to exist before it can be given a configuration, and it can come from either of two places: the identity provider, synced through SCIM, or the admin console, where it is managed as a custom group.

Assignment follows a simple rule. No member ever receives more than one configuration, and the one they receive is the same on all of their devices. Someone who belongs to at least one group with a configuration gets whichever of those configurations ranks highest. Everyone else gets the catch-all configuration, provided one has been set. That second category includes a member whose only group with a configuration was deleted.

Rank is set by dragging the configurations into order on the Managed settings page. Since a person in several groups gets only the top-ranked match, the most restrictive or most specific groups should sit at the top of the list.

There is no layering. A group configuration doesn't merge with another group's configuration, and it doesn't merge with the organization-wide configuration either. Each one therefore has to be complete, holding every setting its group is meant to have. A restriction intended for all members, such as a `permissions.deny` entry for `Read(./.env)`, must be written into every group configuration and into the catch-all.